Claude Tag API IDs, `slch_` for Slack channels and `slws_` for workspaces, can change, and the old value then returns `404`. Exactly two events cause it. One is removal: the channel or workspace is removed and later set up again. The other is replacement: someone sets a channel up again in claude.ai while read-only mode is off, which can replace its record. Key your records by Slack's own IDs so that a fresh lookup is possible. The API is in beta, for Claude Enterprise organizations only.